**We'll end up with several external keys in our Claude API organization, and I'd like to tell them apart without squinting at IDs. Can I label them?**

Yes. Pass `display_name` in the body of `POST /v1/organizations/external_keys`. It is an optional, human-friendly name between 1 and 255 characters long, so an empty string is too short.

```json
{
  "provider_config": {
    "type": "aws",
    "kms_arn": "arn:aws:kms:us-east-1:111122223333:key/abcd1234-5678-90ab-cdef-000011112222"
  },
  "display_name": "prod-us-key"
}
```

The `ExternalKey` object that comes back includes a `display_name` field. It is null when no name was set, so code that shows the name should handle a null value.